Picture a tool that submits a photographed chart along with a written question and expects a written answer. Text and images in with text out matches that design. Add a model whose training data ends in January 2026 and whose knowledge is most extensive and reliable through that same month (its reliable knowledge cutoff), and the description fits Claude Fable 5, called as `claude-fable-5` on the Claude API.